`isVideoOff` is a join parameter in the Zoom Meeting SDK for Windows. According to the Zoom plugin's send-raw-data guide, having `isVideoOff = true` in the join parameters is why a virtual camera, meaning custom video sent into the meeting, shows no video. The guide's fix is to set the field to false. Its video bot example does this on the parameters for joining without login:

```cpp
JoinParam4WithoutLogin& params = joinParam.param.withoutloginuserJoin;
params.isVideoOff = false;  // Video ON to use virtual camera
```